**`registerAppTool` versus `app.registerTool`**

`registerAppTool` and `app.registerTool` are two MCP Apps SDK functions with similar names and different jobs. `registerAppTool` is called on the MCP server, where it registers the tool that opens the view, a view being one rendered instance of the app's UI in Claude. `app.registerTool` is called in the view, where it registers an app tool, a tool that lets Claude change what the open app shows. Despite its name, `registerAppTool` is not the function for app tools. Use the one that runs in the view.